A staff engineer accepts that a rewritten inventory module behaves like the old one. Her worry is whether it is good code for the new stack, something her team would want to maintain.

Step 5 of the code-modernization plugin's `modernize-transform` command covers this with an architecture review. Claude spawns the architecture-critic subagent, which reviews the new code against the best practice of the target stack, the technology the module was rewritten in. The feedback is handled by severity. Claude applies the HIGH-severity items to the code and lists the rest in the transformation notes, `modernized/$system/$module/TRANSFORMATION_NOTES.md`. The review comes after the tests and the notes of Steps 3 and 4. To see what the critic raised that was not applied, the engineer reads that list.